A developer at a theatre company is designing an MCP server and has three things to expose: the season's list of shows, a standard request for a weekly sales summary, and the ability to reserve seats. He is unsure how to model each. MCP offers three building blocks, separated by who uses them. Resources expose read-only data at a URI, which the client application reads and attaches as context, so the show list fits there. Prompts are message templates that a user invokes by name, which suits the weekly summary request. Tools are for anything the model should call, including operations with side effects, so reserving seats is a tool. A lookup that the model itself should call is also a tool, even if it changes nothing. In v2 of the MCP TypeScript SDK, he registers the three with `registerResource`, `registerPrompt` and `registerTool`.